**Two routes to Claude through Google Cloud**

Ravi, a platform engineer at a logistics firm, is told that the company "buys Claude through Google" and is asked to get Claude Code working for the backend team. He finds two different sets of setup instructions and can't tell which to follow.

A Google Cloud project can reach Claude in two ways. One is Google Cloud's Agent Platform, the service formerly named Vertex AI, which Google manages. The other is Claude Models on Google Cloud (Anthropic managed). Claude Code has separate setup steps for each, so Ravi first needs to learn which offering his company uses. If it is Agent Platform, he follows the Agent Platform setup for Claude Code, using either the login wizard or manual environment variables. If it is the Anthropic-managed offering, he follows that offering's own Claude Code setup instead.